**Q: Our schema generator emits `"additionalProperties": {"type": "string"}` for free-form labels. Fine for a strict tool on the Claude API?**

No. Claude structured outputs, which include strict tool use (`strict: true`) and JSON outputs (`output_config.format`), support only one value for that keyword: `false`. A sub-schema there is unsupported, and so is `true`. The keyword is also required on every object in the schema, nested ones included.

For free-form labels, use an array of key and value items, each closed off like this:

```json
{
  "type": "array",
  "items": {
    "type": "object",
    "properties": {
      "key": {"type": "string"},
      "value": {"type": "string"}
    },
    "required": ["key", "value"],
    "additionalProperties": false
  }
}
```